Of the two Claude Platform APIs that offer adaptive thinking, one treats it as a default and the other as permanent. Adaptive thinking is the behavior in which Claude weighs each request and picks how much to reason. The Messages API has it on by default, and some models there let it be disabled. The one that keeps it always on is Managed Agents.